A web tool entry in the `configs` array of `agent_toolset_20260401` configures `web_search` or `web_fetch` in Claude Managed Agents. The entry states the tool twice, in `type` and in `name`, then sets `enabled`. Settings such as `blocked_domains` and `max_content_tokens` sit at the same level as those fields. In this example, the toolset's `default_config` selects the `auto` permission policy.

```json
{
  "type": "agent_toolset_20260401",
  "default_config": { "permission_policy": { "type": "auto" } },
  "configs": [
    { "type": "web_fetch", "name": "web_fetch", "enabled": true, "blocked_domains": ["ads.example.com"], "max_content_tokens": 50000 }
  ]
}
```